How can the Claude API recover Claude's full reasoning when the visible thinking text is only a summary, or is empty? Each thinking block carries the whole thinking in encrypted form, identical whichever `display` value was chosen, in its `signature` field. The same field lets the API check that the block really came from Claude. Its contents aren't meant for applications to interpret, so parsing the string or assuming a particular length is unsafe.